Suppose both a host and an Owner's account could be exposed in a leak on a research preview MCP tunnel in claude.ai. The compromised MCP tunnel procedure handles both, and it is also the route for a possibly exposed private key or cluster. When none of those three is at risk but the Owner's account is, secure the account and check each tunnel. These cases, taken in that order, complete the response for a tunnel with the banner "This is a beta tunnel."